# Questions and answers: why is `AGENTS.md` loading, or not loading?

These answers concern agents-md, the plugin built into Claude Code that supplies `AGENTS.md` files as project instructions according to its `instructionFiles` option.

**My `AGENTS.md` is ignored under the default mode. Why?**
The default, `claude-md-or-agents-md`, steps aside for the entire project when any directory from the root to the working directory holds a `CLAUDE.md`, a `.claude/CLAUDE.md` or a `CLAUDE.local.md`.

**Does my `~/.claude/CLAUDE.md` block it?**
No. Four things are not counted as the project's own files: that personal file, the organization's managed file, a `.claude/rules` file and the `CLAUDE.md` of an added directory.

**I set the option in the project's `.claude/settings.json` and nothing changed.**
That file is not read for plugin options. Use the "Project instructions" picker in `/config`, or place this in `~/.claude/settings.json`, `--settings` or managed settings:

```json
{"pluginConfigs": {"agents-md@builtin": {"options": {"instructionFiles": "claude-md-and-agents-md"}}}}
```

**Will `disableAllHooks` switch the plugin off?**
It will not, and neither will `allowManagedHooksOnly` or `--bare`. Those govern settings hooks and installed plugins, not built-ins. The switch is in `/plugin`, which lists agents-md among the built-ins. With the plugin off, the engine reads `CLAUDE.md` alone.

**Then why do I see no instruction files under `--bare`?**
The plugin is still on, but it has nothing to add. With `--bare` and no `--add-dir`, with `--safe-mode`, or with `CLAUDE_CODE_DISABLE_CLAUDE_MDS`, the engine loads no instruction files. The plugin's walk finds none in those cases, and this holds equally for `CLAUDE.md` and `AGENTS.md`.